A consultant's notes on one client are scattered across many project files. She wants a single profile of that client, and answers to questions like "who works with people who worked on project X" that she can check.

The last two stages of the Claude Cookbook guide "Knowledge graph construction with Claude" cover both needs, using `claude-sonnet-5-5`. Summarization gives hub nodes profiles synthesized across every document that mentions them, with structured time ranges and traceable key facts. Querying turns a subgraph into text, one edge per line, and passes it to Claude, which answers multi-hop questions with edge-level citations grounded in the graph rather than in pretraining. In Python, with `sub` as a NetworkX subgraph:

```python
lines = [f"({s}) --[{d['predicate']}]--> ({t})" for s, t, d in sub.edges(data=True)]
graph_context = "\n".join(sorted(set(lines)))

prompt = f"""Answer using only the knowledge graph below. Cite the specific edges that support your answer.
<graph>
{graph_context}
</graph>
Question: {question}"""
```

On a private corpus where Claude has no prior knowledge, only the grounded answer works.